**How long the spend-alert banner stays**

The spend-alert banner in the Claude for government organization admin portal warns that the billing account's balance is low or has run out. It stays in place until Anthropic adds more credits to the account. One other route clears it: moving everyone to Anthropic-managed seat tiers and deleting the organization's self-managed tiers, since an organization with only Anthropic-managed seat tiers gets no banner.